**Is there a way to do SEO research from inside Claude, or do I need a separate tool open?**

One option is the Semrush plugin, which is listed in the Claude marketplace at claude.com/marketplace/plugins/semrush and can be added to Claude from that page with the "Add to Claude" link. The listing gives its coverage as SEO (search engine optimization), keyword research, competitor analysis, traffic and market analytics, backlink analysis, domain analysis and PPC, meaning pay-per-click advertising. The Semrush plugin therefore spans organic search work, such as keywords and backlinks, as well as paid search and broader market analytics.